**Who decides when both a hook and `canUseTool` can answer?**

The first decision wins. When a Claude Code tool call is sent to the Agent SDK's `canUseTool` callback, or to the tool named by the `--permission-prompt-tool` flag, that host isn't the only party that can respond. Hooks for the permission event run side by side with it, so the call is settled by the host or by a hook, depending on which one answers earlier. The hooks that behave this way are `PermissionRequest` hooks.